Six names describe a Claude Tag channel's configuration in the Claude API: `enabled`, `environment_id`, `guest_policy`, `instructions`, `model` and `reply_mode`. Each shows up twice in the sample channel, once in `settings` and once in `sources`. Beside them sit the timestamps `created_at` and `updated_at`, an `id`, a `type` of `"slack_channel"`, and a `slack` object with Slack's `channel_id` and `workspace_id`. This is the shape of an element of `data` in the example 200 response of the beta List Slack Channels endpoint, `GET /v1/organizations/claude_tag/slack_channels`.